**What `between_tools` did for progress summaries, and what replaces it**

On Claude Sonnet 5.5, `thinking: {"type": "between_tools"}` has two effects in the Messages API: up-front thinking is switched off, and each progress update (longer text between tool calls) comes with a summary. Sending that type to Claude Opus 5.6 produces a 400 error. Progress summaries on Claude Opus 5.6 come from adaptive thinking plus a `display` value. `"updates"` is in beta, needs the `thinking-display-updates-2026-08-18` header and hides reasoning, whereas `"summarized"` mixes reasoning summaries in.

```json
{ "type": "adaptive", "display": "summarized" }
```